A bioinformatician has inherited a gene list and doesn't yet know which databases will matter. Some days he needs to translate identifiers between providers; other days he just wants a quick answer about one gene. For exploratory work that crosses several databases, Claude Science can load broader Python toolkits as skills, and two fit his week.

`bioservices` reaches 40+ services through one unified interface, among them UniProt, ChEMBL, PubChem, Reactome, QuickGO, KEGG, Ensembl and BioMart. It is the choice for pathway analysis or ID mapping across many providers.

`gget` covers 20+ databases, including Ensembl, UniProt, NCBI, ARCHS4, Enrichr, OpenTargets, PDB, AlphaFold and BLAST. It is meant for quick one-liner lookups: gene info, enrichment, a reference genome download or a fast BLAST. Mapping the whole list points to `bioservices`, while checking one gene points to `gget`.